**Decision Guide: Which AI CRM by MakeBox Component Answers the Question?**

The AI CRM by MakeBox plugin for Claude includes four components whose descriptions center on guiding, explaining or choosing. This guide matches common questions about MakeBox's customer relationship management (CRM) product to the component that its listing describes for them. MakeBox MCP is the route through which the plugin works with a CRM location.

**"I already have a CRM location. How do I connect it?"**
This belongs to `ai-crm-setup`, which guides a user through connecting an existing location to MakeBox MCP. The location has to be a compatible one.

**"Where do I find a MakeBox CRM plan?"**
The same component, `ai-crm-setup`, also guides a user to a MakeBox CRM plan, which is sold separately.

**"How does a colleague get added?"**
Team questions go to `ai-crm-team`. It explains the steps an owner takes in the MakeBox MCP workspace: adding the colleague, allocating a paid seat and assigning module permissions.

**"Which tool fits this task, and is the operation supported?"**
For this there is `makebox-crm-api`. It chooses a tool from those available in the current MakeBox CRM connection, and it explains unsupported operations.

**"Are AI agents or knowledge-base operations available?"**
The component `makebox-crm-ai-agents` explains the availability of AI agents and knowledge-base operations in the AI CRM by MakeBox Claude directory profile. Its stated role is to explain availability.

The last two questions both concern what can be used, and they differ in scope. The description of `makebox-crm-api` refers to the current connection, while that of `makebox-crm-ai-agents` refers to the Claude directory profile.